A `content_block_start` event is the place to print a section header when streaming from the Claude API with the Anthropic Python SDK. The event's `content_block.type` says what is beginning: `"thinking"` for a thinking block, `"text"` for answer text. Inside a `with client.messages.stream(...) as stream:` block, the labels are printed like this:

```python
for event in stream:
    if event.type == "content_block_start":
        if event.content_block.type == "thinking":
            print("\n[Thinking...]")
        elif event.content_block.type == "text":
            print("\n[Response:]")
```

The content that belongs under each header arrives afterwards in `content_block_delta` events.